Staff at a city theater already sign in to internal tools with their company accounts. The developer of a rehearsal-schedule assistant would like its Claude access governed the same way, rather than by a key stored in a config file.

Claude in Microsoft Foundry supports Microsoft Entra ID authentication for this. It lets an organization manage access through Azure role-based access control (RBAC) and connect to its existing identity management. Setup has three steps:

1. Enable Microsoft Entra ID authentication on the Foundry resource.
2. Obtain an access token from Entra ID. The Azure CLI can do this with `az account get-access-token`.
3. Send the token in the `Authorization: Bearer {TOKEN}` header.

Requests still go to `https://{resource}.services.ai.azure.com/anthropic/v1/*`, as with API keys. An RBAC role on the resource, such as **Foundry User** or **Cognitive Services User**, is a prerequisite.